`tools/call` is the JSON-RPC method in the Model Context Protocol (MCP), specification version 2026-07-28, that a client sends to invoke a tool provided by a server. The message type is `CallToolRequest`, and it has four fields, none of them optional: `jsonrpc`, fixed to `"2.0"`; `id`, a `RequestId`; `method`, fixed to `"tools/call"`; and `params`, a `CallToolRequestParams` object.

```ts
interface CallToolRequest {
  jsonrpc: "2.0";
  id: RequestId;
  method: "tools/call";
  params: CallToolRequestParams;
}
```